**Looking for embeddings from inside an AWS setup**

For a developer who would like to obtain embedding models through Amazon's software catalog, two locations matter. One holds the products: Voyage AI's models are offered there, with MongoDB as the seller whose profile lists them. The other holds the how-to: MongoDB's documentation explains deployment at https://www.mongodb.com/docs/voyageai/management/aws-marketplace/. The catalog in question is AWS Marketplace, and it is an additional way to get Voyage AI models alongside the Python package, HTTP requests and the TypeScript client.